Asked for JSON schema validation, a coding agent will locate a package, pull in its latest version and produce working code within minutes, Anthropic says. Such speed can become a risk when the agent isn't pointed the right way, since dependencies arrive faster than by manual processes whether or not they were vetted. Extensions add a further concern, because they begin instructing the agent as soon as they connect. "The enterprise guide to securing coding agents" calls this risk "Unvetted dependencies and extensions."